Teachers using a grading-script assistant complain that small fixes take too long. The developer finds that Claude Fable 5.1, working through a shell and an editor, sometimes checks the roster parser, the rubric file and the export module in separate turns. He has started drafting a long paragraph about efficiency.

One sentence addresses it. In coding and computer-use loops, Claude Fable 5.1 might issue implied, independent tool calls one per turn, and this nudge at the end of the current request prompts it to batch them:

```text
First privately list what you need next; then request every item that doesn't depend on another's result in this one response.
```

He sends it after each set of tool results, either as a turn-scoped system message (`role: "system"` with `clear_at: "next_user_message"`, beta header `mid-conversation-system-clear-at-2026-08-21`) or, without that beta, as a text block following the `tool_result` blocks.